**Reply to a teammate: "The log looks fine, so why do turns fail?"**

Hi Dana,

You switched the inference provider on our self-hosted Claude Managed Agents server, restarted it, and saw a line of this form (Amazon Bedrock in this example):

```text
level=INFO msg="upstream credential resolved" provider=bedrock
```

That's the right thing to look for, but its meaning is narrow: the server located a credential for the provider. Whether our account has a given model enabled is a separate matter, and the line doesn't prove it. A missing model surfaces as a `session.error` on the first turn that uses it.

Two other causes are worth ruling out, and each belongs to a different setup.

The first applies when we keep the default provider and name a gateway in `ANTHROPIC_BASE_URL`. Such a gateway might refuse the server-side fallback field or header. If that rejection is why every turn fails, add this to the settings file and restart the servers:

```yaml
inference:
  model_fallback: false
```

The second applies to the `gateway` provider with the `oauth_exchange` credential supplier, where the server gets an assertion from our HTTP callback and exchanges it at our OAuth token endpoint for a short-lived token. When either of those two services fails, the turn ends with a `session.error` event whose type is `model_request_failed_error`. Search the server log for `credential supplier failed`, and that line gives the reason. Only the turn is lost in this case, and the session remains usable.

Tell me which setup you were testing and which model the agent names, and send the matching log lines.

Ravi